**How an API key ends up readable by everyone who clones a repository**

A secret stored in a committed file is visible to each person with a clone of the repository. Claude Code keeps the MCP servers that a team shares in such a file: `.mcp.json`, which `claude mcp add` writes at project scope. A developer who supplies a server's API key on the command line while adding it at that scope would place the real key inside the shared file. The option that does this is `--env`, so leave it out for API keys whenever you use `--scope project`.